**Testing Daily brief without the schedule**

Manual runs are possible while a deployment is paused, so the Daily brief quickstart for Claude Managed Agents recommends leaving it paused for as long as testing lasts. No extra step is needed, because the pause is applied at creation by `agents/setup.sh`. Clearing what the tests left in the state store is the job of `scripts/reset-state.sh`. Deleting the whole set of six resources is done with `scripts/teardown.sh`.